Before a small gym's front-desk staff start answering members' social media messages from Claude, the gym's manager asks a plain question: what exactly gets added, and what address does it talk to?

The Instagram plugin in the Claude marketplace includes three items. The first is a connector named Instagram, the piece through which an Instagram account is connected to Claude, and it connects to `mcp.lia.im`. The other two are components named `configure` and `inbox`. The `configure` component explains how to connect the account, checks whether it is connected and covers disconnecting. The `inbox` component is for reading, triaging and answering Instagram DMs (direct messages) and comments. The manager's answer is therefore one connector, with the address `mcp.lia.im`, and two components.